**Describing a Claude Code plugin entirely from the marketplace**

A marketplace maintainer may list a plugin that ships without a manifest file of its own and still need to give it `mcpServers`, `lspServers`, `userConfig`, or `channels`. Claude Code allows this: when nothing exists at `.claude-plugin/plugin.json` in the fetched plugin, those fields take effect from the marketplace listing, and the `strict` value makes no difference. The object that serves as the manifest is the plugin's entry in the `plugins` array of `marketplace.json`.